**Q: My Claude API agent's sessions are short and never get near the context limit. Any harm in enabling compaction as a precaution?**

If it fires, you pay fidelity and get nothing useful back. Compaction (the `compact_20260112` context edit, a beta feature) replaces the earlier conversation with a summary so that the agent can continue when a conversation gets long. That step is lossy, because specific details get summarized away. The loss buys headroom in the context window, which is a good trade when a session would otherwise run out of space. Sessions that naturally stay under the limit don't need that headroom, so skip compaction for them. It's worth trying first when dialogue is the primary context and conversations run long, while watching for specific figures disappearing in the summary.